**Putting `text_editor_20250728` in the `tools` array (Python)**

The string `text_editor_20250728` identifies the text editor tool version that Claude 4 and later models use. It goes in the `type` field of an entry in the Messages API `tools` array, beside the name `str_replace_based_edit_tool`. With that entry present, Claude can request views and edits of text files, which the application carries out.

```python
client = anthropic.Anthropic()

response = client.messages.create(
    model="claude-opus-5-6",
    max_tokens=1024,
    tools=[{"type": "text_editor_20250728", "name": "str_replace_based_edit_tool"}],
    messages=[{"role": "user", "content": "Add docstrings to primes.py."}],
)
```